**What date format does the analytics usage query take, and how far back can I go?**

The Usage and Cost Analytics API (beta) takes RFC 3339 timestamps with a UTC offset, for example `2026-09-01T00:00:00Z`. `starting_at` is inclusive and `ending_at` is exclusive. To cover all of September 2026, send `starting_at=2026-09-01T00:00:00Z` and `ending_at=2026-10-01T00:00:00Z`, and nothing from October 1 is included.

Two conditions bound the lookback, and `starting_at` has to meet both: it must be on or after January 1, 2026, and it must fall within the last 456 days. These rules hold for `GET /v1/organizations/analytics/usage` and `GET /v1/organizations/analytics/cost` alike.